Chloe, a project coordinator, reopens her team's issue board and sees earlier figures for a moment before they change. She suspects a glitch, but this is how a connector-backed Claude Code artifact works. Such an artifact is a web page on claude.ai that calls MCP connectors, the connected tools on a claude.ai account, when someone views it. Responses are cached in the viewer's browser, so a reopened page renders from the cached responses immediately and then updates with fresh results.

The page fetches data when it loads, and it can also refresh on an interval or when a viewer uses a refresh control on the page. Connector calls from artifacts are available on Pro, Max, Ultra, Team, and Enterprise plans and require Claude Code v2.1.209 or later.